Counsel for a distributor suing over a broken contract has hundreds of dated events and needs to see which ones actually prove the claim.

The chronology skill in the litigation-legal plugin of Anthropic's anthropics/claude-for-legal repository tags events by significance, and its plaintiff framing, also called offensive framing, reads them from the side proving a claim. A 🔴 tag marks an event that does one of three things: it establishes an element of the claim (liability, causation, damages, notice), it closes a gap the defense will try to open, or it starts a statute-of-limitations clock in the plaintiff's favor.

A 🟡 tag marks an event that supports the claim but is subject to impeachment. A ⚪ tag marks background context. An event establishing that notice was given would therefore be 🔴, while helpful evidence that is open to impeachment would be 🟡.